"I switched it on yesterday and nobody can use it," a support engineer named Darius writes in a ticket. He had set `skipApprovalsEnabled` to `true` so that staff could run tasks without prompts, yet the mode remains off.

In Claude Desktop on 3P, three conditions turn off the **Skip all approvals** mode (also called bypass permissions mode) even where `skipApprovalsEnabled` is `true`. Any one of them is enough:

- The key `disableBypassPermissionsMode` is `true`.
- Claude Code managed settings on the device set `permissions.disableBypassPermissionsMode` to `"disable"`.
- The organization is HIPAA-ready and uses the Enterprise Admin Console.

Darius should check each one, and confirm that devices run Claude Desktop 20.3155.0 or later, which the mode requires. Before changing either setting, he should remember that no safety classifier reviews Claude's actions in this mode.